Tracking what the company pays for its SaaS tools takes Fatima, a procurement specialist, four separate chores: checking vendor sites, crunching numbers, building a spreadsheet and writing a note for leadership. Her developer colleague assumed that meant four separate automations.

One agent in Claude Managed Agents can combine these capabilities in a single run. It searches the web for current pricing pages, checks for plan tier changes, and flags new features that might affect contracts. It runs a cost analysis in Python inside the sandbox, the isolated container where Claude works. It uses an Excel spreadsheet skill, and it writes an executive summary. The developer defines one agent with those tools and capabilities and starts a session, meaning one run, each time Fatima needs the report.